Reports prepared for a small business owner get acted on, and they travel onward to accountants, boards and banks. For that reason an invented zero does more harm than saying nothing, while an openly named gap helps the owner. A skill that genuinely cannot determine a figure should state this and go no further, and it should tell the owner which numbers can be trusted rather than explain the technical mechanism. Anthropic's Small Business plugin takes this position in `absent-is-not-zero.md`.